**The token-counting endpoint as an ingestion gate (Claude API)**

The Claude API token-counting endpoint can act as an ingestion gate, a check placed ahead of the model call for user-supplied input that has no size bound. The order is to count first and then decide. A payload that turns out to be oversize can be handled in one of three ways: truncate it, summarize it, or route it to the Files API. The gate keeps an unexpectedly large submission from going straight into the prompt as input tokens.